When Claude Code makes the same mistake a second time, take it as a sign of a missing rule and write a single line to cover it. Switching frameworks, test runners or lint rules is another prompt to revise the project's instructions, as is the initial cleanup of the draft that `/init` generates. Once a quarter, skim and remove stale entries, because outdated guidance does more harm than having none. This upkeep treats `CLAUDE.md` as onboarding material that evolves rather than as a specification.